**Releasing connections at a known moment**

At the bottom of a script that writes auction-catalog descriptions sits an odd pair of lines: one deletes the Claude client variable, and the next forces Python's garbage collector to run. The author wanted the network connections released before the script began resizing photos.

The trick leans on the Anthropic Python SDK's default, which closes the underlying HTTP connections when the client is garbage collected. Two explicit options give him the timing directly. One is to call `client.close()` once the last request is done. The other is to use the client as a context manager, which closes it on leaving the block:

```python
from anthropic import Anthropic

with Anthropic() as client:
    message = client.messages.create(
        model="claude-opus-5-6",
        max_tokens=1024,
        messages=[{"role": "user", "content": "Describe an oak writing desk."}],
    )

# HTTP client is automatically closed
```

Code that doesn't care about the moment of closing can keep the default.